`session.status_terminated` is the sole Claude Managed Agents webhook (beta) that surfaces the end of a session's primary thread. It fires when the session is archived or when an unrecoverable error terminates it. The similarly named `session.thread_terminated` has a narrower scope: it fires for child threads in a multiagent session, when such a thread was archived or exhausted its retries, and never for the primary thread.